Priya volunteers at a community garden and is explaining the watering schedule to a new member who speaks French. They are sharing her phone, and the new member looks unsure about which part of the screen is meant for him.

Claude's live translation keeps a fixed arrangement during the conversation. The other person's language is at the top of the screen, and the user's language is below it. Priya started the session with English as her language, so French appears at the top and English underneath. She can point the new member to the upper area and read the lower one herself. Claude also says each translation aloud.

This beta feature is offered on Pro, Max, and Ultra plans, in Claude for iOS (iPhone only) and Claude for Android.